Routing a call to the right handler takes two fields when a Claude Messages API application uses `computer_toolset_20260801` or `browser_toolset_20260801`. A handler that looks for an `action` field in `input` finds none, since `input` contains only the member's parameters. One keyed on `name` alone can collide with a custom tool of the same name, or confuse the two toolsets' `screenshot` members. The reliable key pairs `name` with `toolset_name`, whose value is `computer` or `browser`.